A property-listings assistant built on `claude-sonnet-5-6` answers buyers' questions over many turns, until one request returns a 400 saying a thinking block "is bound to a different conversation." Its developer has a long history to search and no idea where to begin.

The error comes from the prefix check in preserved thinking on the Claude API, which fails a thinking block when content before it changed after Claude produced it. That narrows the search: the change sits before the first block the API names, such as `messages.1.content.0`.

Read the rest of the message too. Where the API can tell, it names what changed: `system`, `tools`, the first message or block that differs, content that is missing or new, or an earlier thinking block that is missing or out of order. Treat that sentence as a hint for a person. Its wording can change, so code shouldn't match on it.